**Why does my check `stop_reason == "end_turn"` never match on the Managed Agents stream, even though the agent clearly replied?**

You are comparing an object with a string. On the `session.status_idle` event in Claude Managed Agents (beta, `managed-agents-2026-04-01`), `stop_reason` is an object, and `end_turn` is the value of its `type` field. Compare that nested field instead.

A simple turn streams three events in this order:

```
event: session.status_running
data: {"type":"session.status_running","id":"sevt_...","processed_at":"..."}

event: agent.message
data: {"type":"agent.message","id":"sevt_...","content":[{"type":"text","text":"I'll review..."}],"processed_at":"..."}

event: session.status_idle
data: {"type":"session.status_idle","id":"sevt_...","stop_reason":{"type":"end_turn"},"processed_at":"..."}
```

The agent's words are in the `content` blocks of `agent.message`. Handle `requires_action` separately, because it means that the agent is unfinished and the session awaits your tool confirmation or custom tool result.